**The size thresholds for instruction files in Claude Code**

Claude Code reads instructions from `CLAUDE.md` files, from rules files in `.claude/rules/`, and from files imported with `@path`. Several size thresholds apply to them, and each has a different consequence.

The first is advisory. Once a CLAUDE.md passes 200 lines, it takes up more of the context window and Claude may adhere to it less consistently.

The second produces a warning. In the terminal, `/status` flags any CLAUDE.md, rules file, or `@path` import that loads at session start and is too large. For a 200K context window, the per-file warning begins at 40,000 characters. Several files that are each below that size can still trigger a warning if their total passes a combined limit.

The third shortens what Claude receives. It governs files that load on demand instead of at launch, such as a subdirectory's `CLAUDE.md` or a path-scoped rule, and Claude gets only the start of a file that exceeds it. Claude Code didn't apply this limit before v2.1.309. The figure depends on the session:

| Context window | Model | Limit per file |
| :- | :- | :- |
| 200K | | 40,000 characters |
| 1M | Claude Opus 4.6, Claude Sonnet 4.6 | 200,000 characters |
| 1M | Later models | 150,000 characters |

The fourth drops the file: Claude Code skips a CLAUDE.md over 4 MiB.

With a 200K context window, the number 40,000 appears twice. For a file that loads at session start it marks where the `/status` warning begins, and for an on-demand file it marks the limit.